A podcast research tool prepares briefing notes from white papers, many at a time. Its developer has each paper encoded already and has drafted the prompt, but the first attempt glues the encoded string onto the end of the question as one long piece of text.

In a Message Batches API request to Claude, the PDF and the prompt are separate blocks in the user message's `content` list. The `document` block comes first. Its `source` has three fields: `"type": "base64"`, `"media_type": "application/pdf"` and `data`, which holds the encoded file. The `text` block with the prompt follows, in line with the practice of placing PDFs before text. In Python:

```python
messages = [
    {
        "role": "user",
        "content": [
            {
                "type": "document",
                "source": {
                    "type": "base64",
                    "media_type": "application/pdf",
                    "data": pdf_data,
                },
            },
            {"type": "text", "text": "Write briefing notes for the host."},
        ],
    }
]
```

This list is the `messages` value inside an entry's `params`.